# Dissecting Amazon Bedrock IDs for Claude, segment by segment

Take this string, which is the kind of ID that the `bedrock-runtime` endpoint expects, and read it from left to right:

```text
global.anthropic.claude-opus-5-5
```

**`global.`** is an inference profile prefix; `us.` is another. Prefix plus base model ID forms an inference profile ID. The available prefixes are listed for each model.

**`anthropic.claude-opus-5-5`** is the base model ID. Dateless Claude models (4.6 generation and later) follow `anthropic.claude-{name}-{major}[-{minor}]`, the same pattern that gives `anthropic.claude-opus-4-7`, `anthropic.claude-opus-5` and `anthropic.claude-sonnet-5`.

**The end of the string** is bare. Bedrock IDs from Claude Sonnet 4.6 onward have no suffix, as in `anthropic.claude-sonnet-4-6`. Claude Opus 4.6 was the last to end in `-v1`, giving `anthropic.claude-opus-4-6-v1`.

Now a specimen from before the 4.6 generation, Claude Haiku 4.5:

```text
anthropic.claude-haiku-4-5-20251001-v1:0
```

It has two extra parts: the snapshot date `20251001` and the suffix `-v1:0`, which closes dated IDs on `bedrock-runtime`. It also lacks a part, because calling the model requires adding an inference profile prefix such as `global.` or `us.` at the front.

Removing the Bedrock-specific pieces, `anthropic.` and `-v1:0`, leaves `claude-haiku-4-5-20251001`, the model's ID on the Claude API. Changing the hyphen before the date to an at sign then gives `claude-haiku-4-5@20251001`, its ID on Claude Models on Google Cloud (Google managed).